**Why is there an `is_error: true` tool result when my MCP tool worked?**

*The server logs show that my MCP search tool finished normally and returned a resource link. Yet Claude was sent an error result, and nothing was thrown in my Node process. Bug?*

That behavior is intended. Your tool came from `mcpTools()`, the Anthropic TypeScript SDK's beta converter for Model Context Protocol (MCP) tools, and a resource link is a value that the Claude API doesn't support. When such a tool returns an unsupported value, `anthropic.beta.messages.toolRunner()` sends Claude a tool result marked `is_error: true`. It doesn't raise `UnsupportedMCPValueError` to your code. An unsupported MIME type in the tool's output is handled the same way.

The exception is thrown elsewhere: `mcpMessages()` and `mcpResourceToContent()` raise `UnsupportedMCPValueError` for those values.